While writing a reusable Terraform module, Anika is deciding how much care to give the case where an agent on Amazon Bedrock comes back with no default AWS role at all. She would also like to create such an agent to test against.

The relevant attribute is `execution_identity` on `anthropic_beta_bedrock_agent`, the data source for a Managed Agents agent on Amazon Bedrock in the public beta Anthropic Terraform provider. It holds the IAM role that a session of the agent can take when the create-session request names no role. The attribute is null only for an agent that was stored with no role, and no request can create such an agent. Anika therefore cannot produce her test case through a request, though her module can still check for null:

```hcl
output "has_role" {
  value = data.anthropic_beta_bedrock_agent.this.execution_identity != null
}
```